**I'm new to the Claude Agent SDK and have been browsing Anthropic's claude-cookbooks repo. In the Chief of Staff Agent example, what does the main agent actually have to work with once a user talks to it?**

The architecture diagram in `claude_agent_sdk/chief_of_staff_agent/flow_diagram.md` draws one arrow from the user to the Chief of Staff Agent, and six arrows from that agent outward. They lead to:

1. a `CLAUDE.md` file, which serves as the agent's memory
2. a `financial_data/` directory
3. tools
4. slash commands
5. output styles
6. hooks

The user is connected only to the Chief of Staff Agent in this diagram. All six components hang off the main agent, with no direct arrow from the user to any of them.